**Reading `found` in `purview_sensitivity_labels`**

In Claude's Compliance API, the `purview_sensitivity_labels` field of a `claude_project_document_uploaded` activity reports the Microsoft Purview sensitivity labels of the uploaded document's file, with a `type` and, for `found`, a `labels` list. A `type` of `found` does not by itself mean that the file had a label. Only `found` together with an empty `labels` means that no label was found in the file. A rule meant to catch labeled files has to test the entries of `labels`, not just `type`.

```json
{"type": "found", "labels": []}
```

This value reports no label.